The ElevenLabs listing in the Claude marketplace, found at claude.com/marketplace/plugins/elevenlabs, offers a connection between Claude and a user's ElevenLabs workspace. Once connected, the user can build with ElevenAgents, the ElevenLabs voice and chat agents, and manage those voice agents without leaving the chat. The listing's tagline reads "Manage your ElevenAgents voice agents in your chat." To get started, the user signs in with ElevenLabs.